Some Claude Code users want to scroll with the mouse wheel in fullscreen mode without the interface reacting to clicking, dragging or hovering. Select menus in fullscreen, including permission prompts, `/model`, `/config` and others, became clickable with release 2.1.187. Release 2.1.195 then supplied a way to turn off those pointer interactions while leaving wheel scroll in place, through the environment variable `CLAUDE_CODE_DISABLE_MOUSE_CLICKS`.